Users setting up the ip-legal plugin from anthropics/claude-for-legal can see which of their files shaped the practice profile, because those files are listed inside `## IP practice profile`. Before listing them, Claude has read each one, pulled out clause defaults, OSS (open source) acceptable-use rules, enforcement triggers and approval thresholds, and used them to drop any Part 4 or Part 5 question already settled while confirming unclear points. The cold-start-interview skill calls this list `Seed documents reviewed`.